A subtitle editing tool sends each caption to Claude as its own content block, and its developer wants to know how far back a stored portion of the prompt can sit and still be found. In Claude prompt caching, the lookback window is 20 blocks. For each breakpoint (a block marked with `cache_control`), the system checks at most 20 positions for a matching cache entry, and the breakpoint itself counts as the first.

A breakpoint on caption block 60 therefore covers blocks 60 down to 41. An entry at block 41 is found, while one at block 40 is not. If the window holds no match, checking stops, unless the Messages API request has another explicit breakpoint, in which case checking resumes from there. A second `cache_control` marker on block 40 gives the tool another window starting at that block.